**`extraKnownMarketplaces` and `enabledPlugins`**

`extraKnownMarketplaces` and `enabledPlugins` are the two keys in Claude Code managed settings that a Team or Enterprise organization sets to roll out its own plugin to developers' machines. `extraKnownMarketplaces` registers the organization's marketplace, the repository that lists its plugins. `enabledPlugins` installs plugins from that marketplace. The settings are delivered through server-managed settings, an MDM policy, or a `managed-settings.json` file.